**Operations log: three runs of `setup init` against one output directory**

This fictional log follows an MCP tunnel (research preview on Claude Platform) deployed with Docker Compose. `API_URL` and the Workload Identity Federation variables are already available to the command, and `/path` stands for the output directory.

**Entry 1: first provisioning.**

```bash
docker compose run --rm setup init --output=dir:/path --token-version=1
```

No `--tunnel-id` or `TUNNEL_ID` was supplied and the directory was empty, so the command created a tunnel. It then generated a certificate authority (CA) and a server certificate, registered the CA, retrieved the tunnel token and wrote everything to `/path`. Because `--cert-duration` was absent, the server certificate received the default validity of `2160h`, or 90 days.

**Entry 2: same command, repeated.** A colleague worried that this would produce a second tunnel. It did not: on a re-run, the tunnel ID stored in the output is reused. The token was not rotated either, since `--token-version` was still `1`.

**Entry 3: token rotation.**

```bash
docker compose run --rm setup init --output=dir:/path --token-version=2
```

`--token-version` is a change-detection string, and a value different from the last one triggers rotation of the tunnel token. The flag has no default. We started at `1` because the Compose example and the Helm chart do.

**Notes for the next operator.** To attach to a tunnel that already exists, pass its `tnl_...` ID with `--tunnel-id`. To issue a server certificate with a lifetime other than 90 days, set `--cert-duration`, which both `setup init` and `setup renew-cert` accept.